The /where-things-live skill in Claude for Nonprofits, used in Claude Cowork, builds a map of an organization's records. Claude asks where each kind of record is kept, such as donor and gift records, grant files and budgets. It shows the whole map in the chat, where the user should review it and correct any wrong location, and then confirms that the map is saved to memory. Only the name of the tool or place is saved for each record, never details from the records. Saving for later chats requires memory turned on and a task that runs in the cloud.